**Naming the tool once is sufficient**

An override in the Claude Managed Agents (beta) toolset doesn't have to state its tool twice. These two `configs` entries are both valid:

```json
{ "name": "grep", "enabled": false }
```

```json
{ "name": "grep", "type": "grep", "enabled": false }
```

The same freedom holds for any entry limited to `name`, `enabled` and `permission_policy`, and SDK typing leaves the serialized JSON as it is. The server works out the missing value from `name` and always includes it in responses. The field it fills in is `type`.